**I'm a first-year and the partner asked me to check: the output of Anthropic's diligence-grid agent still needs a lawyer to read the documents before anything goes in a disclosure schedule, correct?**

Correct. The README for the `diligence-grid` template in anthropics/claude-for-legal warns that every cell is a lead needing verification, not a finding. A grid does not count as a representation, a disclosure schedule or a diligence memo until a lawyer has read the underlying documents. Each cell carries a verbatim quote so that checking goes quickly. The intended workflow has the reviewer read the document, check the quote against it, and mark the `Verified` column. A lawyer then decides what goes into a rep, a schedule or a memo.